Three `max_tokens` values (the per-response output cap) were compared on Anthropic's internal repository-task benchmark, with each model at its default Messages API effort and costs at list prices. At 16,384, the cap ended 25% of Claude Opus 5.5's attempts: 57.6% of tasks were solved versus 75.6% at 64,000, at $5.38 USD per solved task both times. It ended 85% of Claude Fable 5.2's attempts: 20.3% solved at $27.96 USD, versus 77.4% at $24.42 USD for 64,000 and 78.2% at $24.52 USD for 128,000. The models ran separately, so compare caps only within one model.